Someone archives the `environment` that a recurring agent depends on, or session creation hits a rate limit at the scheduled minute. In such cases the Claude Managed Agents (beta) scheduled deployment fails to trigger, and no session exists to inspect. The attempt still leaves a trace, because the platform logs every try, successful or not, apart from any session's lifecycle. That log entry is called a deployment run.